Client-side fallback, the beta Claude SDK middleware that retries a refused request on the next model in a list, supports twelve models: `claude-fable-5-2`, `claude-mythos-5-2`, `claude-fable-5-1`, `claude-mythos-5-1`, `claude-fable-5`, `claude-mythos-5`, `claude-opus-5-6`, `claude-opus-5-5`, `claude-opus-5`, `claude-sonnet-5-6`, `claude-sonnet-5-5`, and `claude-haiku-5-5`. It handles calls made through the SDK's beta Messages methods.